**The helper-telemetry header in the Anthropic Ruby SDK**

The helper-telemetry header holds a set of values. CLAUDE.md in anthropics/anthropic-sdk-ruby tells contributors to append to it and de-duplicate it through the existing merge helper instead of overwriting it. The same passage on clobbered headers notes how casing works: header names compare case-insensitively inside the SDK, but `Net::HTTP` re-canonicalizes their casing on the wire.